Over ssh or inside tmux, Claude Code may be unable to detect whether the terminal supports hyperlinks. On July 21, 2026, version 2.1.217 improved the footer's PR badge links so that they were clickable in those cases anyway. A user who did not want that behavior could decline it by setting `FORCE_HYPERLINK=0`.